**Why couldn't Grab just keep supporting its merchants the traditional way?**

Traditional support models could not serve Grab's diverse merchant base efficiently while keeping the advice personalized, according to Anthropic's case study on Grab's Claude-powered Merchant AI Assistant. Small merchants needed a different kind of help than more established ones, though both deserved equal quality. The case study frames Grab's challenge as democratizing enterprise-level account management. In practice that meant putting high-quality business recommendations within reach of every merchant partner, whatever its size, at any time of day, across the region's varied markets and languages.